**We're about to turn on the Claude Tag session retention period. I'm nervous it'll sweep up our projects and chats as well. What does it touch?**

Your chats and projects are outside its reach. **Retention period for Claude Tag sessions**, an Enterprise plan setting, starts to matter once your organization sets a period of 30 days or more. It can then delete sessions that have been inactive longer than that period, transcripts included, although some sessions are kept longer.

It covers archived sessions, sessions that use a member's personal connectors, and sessions that other deletion actions leave in place. It doesn't delete chats, projects, other sessions, Claude's memory notes, or the artifacts a session published to claude.ai.